**Q: How do I tell which agent a deployment is using, and which version of it?**

Read the `agent` field of the deployment object. In Managed Agents (beta, Claude API), a deployment is a configured instance of an agent, and the `BetaManagedAgentsDeployment` object points to that agent. The sample response from the Unpause Deployment endpoint shows this shape:

```json
"agent": {
  "id": "agent_011CZkYpogX7uDKUyvBTophP",
  "type": "agent",
  "version": 1
}
```

The `id` names the agent, `type` is the string `"agent"`, and `version` is a number, 1 in this case. Don't confuse `agent.id` with the top-level `id`, which belongs to the deployment and starts with `depl_` in the same sample.